**New to Claude. Skills and plugins sound like the same thing. Are they?**

They are related but distinct ways to customize Claude. A skill teaches Claude how you like a particular task done, and Claude follows those steps whenever that task comes up. A plugin is a bundle built for a role, packaging skills together with connectors, which are the links between Claude and apps such as Google Drive, Gmail or Slack. If you want one recurring task handled your way, use a skill. If you want a set of skills and connectors suited to your job, add a plugin.